**MCPB for firewalled systems, zero trust, and private operations**

An MCPB (MCP Bundle, `.mcpb`) runs a local MCP server on the user's machine for Claude Desktop, while a remote connector runs on the developer's servers over HTTPS. MCPB is the choice over a remote connector when the integration needs any of the following:

- access to systems behind your firewall, such as an issue tracker, internal wikis, or private databases
- zero-trust compliance inside corporate network boundaries
- privacy-sensitive operations that should not leave the user's machine